**Fitting a chart in the bottom-right quadrant of a 4:3 slide**

A box 4.5 inches wide and 3.0 inches tall, starting 5.0 inches from the left edge and 4.1 inches from the top, fits a chart into the bottom-right quadrant of a 4:3 slide. Paired with 10pt labels and a bold 12pt title, those measurements appear in PptxGenJS options for a pie chart as follows:

```javascript
x: 5.0, y: 4.1, w: 4.5, h: 3.0,
dataLabelFontSize: 10, legendFontSize: 10,
titleFontSize: 12, titleBold: true
```

Both the pie and the horizontal bar examples use this position in fsi-strip-profile, the strip profile skill of the investment-banking plugin in Anthropic's anthropics/financial-services repository.